**Do I need to get an Owner to add a CA before installing, if I'm going the setup token route for our MCP tunnel in Claude Enterprise?**

Adding the CA by hand isn't part of that route. With the setup token option, the tunnel stack's setup component creates the certificate authority (CA) and adds it. The same component issues the server certificate and renews it. An Owner adding the CA in claude.ai belongs to the two options where you bring your own certificates. Keep in mind that with a setup token the CA key is in the deployment, and that replacing the CA before it expires is still up to you.